To see which data sources exist or to bring in a CSV, Claude has the tools `list_data_sources` and `upload_csv`. Reading and describing tables falls to `read_table`, `describe_table` and `describe_column`, while `aggregate_table` and `pivot_table` cover aggregation and pivoting. These tools, along with `get_report_guide` and `ping`, belong to Rippit, a Claude marketplace plugin for large datasets.